Helen, a software architect, has a script that runs web searches one after another and then attempts charts and a write-up in the same pass. She wants a working example of splitting that job into stages.

The Multi-Agent Research System, the Python `research-agent` demo in the `anthropics/claude-agent-sdk-demos` repository, shows that split. It uses subagents, helper agents started by a coordinating agent, in a fixed order:

1. The Lead Agent breaks the request into 2-4 subtopics.
2. It spawns Researcher subagents in parallel to search the web, and each one saves findings to `files/research_notes/`.
3. It spawns a Data Analyst to extract metrics and generate charts in `files/charts/`.
4. It spawns a Report Writer to create the final PDF in `files/reports/`.

For Helen, the parallel step replaces her one-at-a-time searches, while analysis and writing follow as separate stages.